Bug reports arrive by email at an open-source project, and a triage bot converts each one into a JSON ticket that must match a schema. After enabling automatic retries on a second model, the maintainer deleted the check for declined requests. Now the parser occasionally gets no ticket and crashes.

The retries come from server-side fallback, a Claude Messages API beta that runs a refused request again on another model. It doesn't guarantee an answer when a schema is involved. If the request also uses structured outputs or strict tool use, the caller can receive a refusal with no further fallback attempt.

The check has to return before parsing. In Python, for the bot's `response`:

```python
if response.stop_reason == "refusal":
    print("No ticket produced; route this report to a person.")
```

Anthropic's reference on server-side fallback responses lists the specific cases under structured outputs and strict tool use.